**Moving a live MCP tunnel's Anthropic traffic rule onto the forward proxy**

Two edits and one apply take away a running Claude Enterprise MCP tunnel's direct path to Anthropic on Helm. First, the forward proxy's IP ranges and port go into `networkPolicy.egress.anthropic` in `values.yaml`. Next, the proxy's temporary entry comes out of `networkPolicy.egress.mcpServers`, with other entries untouched. Last, the updated values are applied to the running stack. Begin only after `doctor` confirms that all pods use the HTTP forward proxy. Together these steps are known as finishing the egress policy.